Loading a plugin for a single session, with no install step, is done in Claude Code's shell by passing `--plugin-dir` to the `claude` command. A developer working from the Agent SDK instead of the shell needs the matching mechanism on that side. In the Agent SDK, the equivalent of that flag is the option named `plugins`.